`claude update` verification and background service startup were both improved in Claude Code 2.1.162 to cope with endpoint-security scanning of new binaries. Previously these steps failed after 5 seconds. Since that release, they wait out the scan instead of giving up. The update command concerned is:

```
claude update
```